To get a podcast show-notes agent running quickly, its developer copied all the exported variables from the admin tool's output into each job's container. A teammate reviewing the launcher asks what one of those containers could reach if the agent's shell read its own environment variables.

It could reach far more than its own job. On a self-hosted Claude Managed Agents server, the `cma-server-admin` CLI prints `ANTHROPIC_ENVIRONMENT_KEY` when it creates an environment, and the server accepts that key for every session in that environment. A session's container needs access to one session only, so production workers must never receive the key there.

The right credential for the container is the work item's secret. The server accepts it for that single session and no other. Remove the key from the container's settings, put the secret in a file that only the container's user can read, and point `ANTHROPIC_WORK_SECRET_FILE` at it.